**Both CA slots are taken. Must I always revoke one first?**

*My understanding was that two unrevoked certificates on a Claude Enterprise MCP tunnel always means "revoke something." True?*

Revoking is only the fallback. With two unrevoked certificate authorities (CAs) under **Certificates**, take the first case that fits:

1. A replacement is partway done, and its setup didn't stop at the two-certificate limit. Continue it with the old fingerprint from your records, and make no room.
2. Two clusters or first hosts each use one of the CAs. Remove one install.
3. Anything else. Revoke an unused certificate.

When setup did stop at the limit during a replacement, don't restart the procedure. Make room, then pick up at **Run setup** with the old fingerprint that you recorded.